To give one Claude API call more attempts than the two retries that the Anthropic TypeScript SDK allows by default, put a higher number in the options object that follows the request parameters. To switch retrying off for every request, set 0 when constructing the client with `new Anthropic({ maxRetries: 0 })`. Both adjustments use the same option, `maxRetries`. Here a single request is allowed five retries:

```typescript
await client.messages.create(
  {
    max_tokens: 1024,
    messages: [{ role: "user", content: "Hello, Claude" }],
    model: "claude-opus-5-6"
  },
  { maxRetries: 5 }
);
```